The `usage` metrics in a Claude API response report both input and output token counts. This holds for a tool use prompt, meaning a request that gives Claude functions to call through the `tools` parameter, just as it does for any other API request. A developer can read both counts from the response that the tool use request returns.